# Decision guide: does the Claude apps gateway fit your organization?

The Claude apps gateway is a self-hosted service for organizations that must, or prefer to, route Claude Code inference through their own cloud provider. Work through these questions before committing to it.

**Which protocol does your identity provider use?** Any OIDC-compliant provider works directly. If yours offers only SAML, LDAP, or another non-OIDC method, the gateway doesn't support it, and you need an OIDC bridge in front.

**How many OIDC issuers do your developers sign in through?** A single issuer needs a single gateway. The gateway is not multi-tenant, so each additional issuer means running another instance.

**Do developers rely on server-side web search?** They lose it. The Claude Code CLI has no view of the upstream provider that the gateway picks, can't confirm that the provider supports web search, and so turns WebSearch off for gateway sessions.

**Do they use Remote Control or `/design-sync`?** Neither is available. Trying Remote Control produces a CLI error that names the gateway. `/design-sync` depends on claude.ai, a service the CLI doesn't contact on gateway sessions.

**What usage visibility do you want?** Your collector gets usage telemetry with the model, token counts, and developer identity. Prompt and completion content is not logged or stored by the gateway. If you want more, you can choose logs and traces per destination, keeping in mind that they can contain prompts, responses, commands, and file paths.

An organization with no requirement to route through its own cloud provider, and that wants features such as SCIM provisioning or Claude Code on web and mobile, may be better served by Claude Enterprise.